**Safety checks and the search of other sessions**

A safety check that blocks Claude's reply changes how the search of other sessions treats that chat or task. In Claude Desktop on third-party (3P), version 20.3155.0 or later, the search leaves the session out. One exception applies: if another attempt got past the block, this exclusion doesn't apply to the chat or task.